**Vaadin Skills plugin for Claude: how many skills, and what are they called?**

Five skills are listed for the Vaadin Skills plugin in the Claude marketplace. The aura-theme skill generates and customizes Aura theme CSS configurations. The vaadin-browserless-testing skill writes tests that run inside the JVM. For forms and data-entry views there is vaadin-form-layout, and for polished Vaadin 25 interfaces there is vaadin-frontend-design. The last one, vaadin-usage-review, reports custom workarounds where an official Vaadin API or component already exists. Four of the names begin with "vaadin-", and aura-theme is the exception.